An archived session in Claude Tag is one that Claude has stopped using but that hasn't been deleted. Archiving happens to a thread's session after someone sends `@Claude !restart`, to a session that closed because the thread's first message was deleted, and to channel-level sessions that Claude replaces after about an hour of quiet or about a day of age. The full transcript is kept until the channel's or workspace's data is deleted, a retention period for sessions deletes the session, or the session is deleted through the Compliance API.